**Look-alike pairs in EFS setup on Google Cloud**

Platforms that set up Enterprise Frontier Safeguards (EFS) for their end customers on Claude models on Google Cloud (Google managed) run into several terms that are easy to swap. EFS is in beta (Preview on Google Cloud).

**Project ID and project number.** The ID is what you enter when linking a project. The number goes into the approval request to your Anthropic account team, one for each project that will call Claude with EFS, together with your organization's name and whether you'll use your own encryption key. Print it like this:

```bash
gcloud projects describe PROJECT_ID --format='value(projectNumber)'
```

**Two gcloud sign-ins.** `gcloud auth login` signs in the gcloud CLI, a prerequisite along with the `ant` CLI, `jq` and Terraform 1.9 or later. `gcloud auth application-default login` comes later, just ahead of `terraform init`, `terraform plan -out=efs.plan` and `terraform apply efs.plan`, which create the buckets.

**Region and bucket location.** A region is a group of endpoints. A location is where that region's bucket has to be.

| Region | Endpoints | Location |
| --- | --- | --- |
| `us` | US multi-region | `us-west3` |
| `eu` | EU multi-region | `europe-west4` |
| `global` | Global | `us-east4` |

Every region in use needs a bucket of its own. Bucket names must be globally unique, and neither name nor location can be changed afterward.

**Two Business Associate Agreements (BAAs).** A BAA with your cloud provider still doesn't allow traffic with protected health information (PHI) to use EFS. A BAA between your company and Anthropic means EFS is not currently available for your organization on this platform.